**Handing OAuth tokens to the Zoom plugin's connectors**

To give the bundled MCP (Model Context Protocol) connectors of the partner-built Zoom plugin their bearer tokens, a user exports them in the shell and then either restarts Claude Code or re-enables the plugin. That last step makes the bundled MCP server start again with the token.

```bash
export ZOOM_MCP_ACCESS_TOKEN="YOUR_ACCESS_TOKEN"
export ZOOM_DOCS_MCP_ACCESS_TOKEN="YOUR_DOCS_ACCESS_TOKEN"
```

The dedicated Zoom Docs connector takes its token from `ZOOM_DOCS_MCP_ACCESS_TOKEN`, while the main Zoom MCP connector uses `ZOOM_MCP_ACCESS_TOKEN`.